# How to delete a pending invite with curl (Claude API)

Use these steps when someone was invited to your organization and you want to withdraw the invitation while it is still pending. The call goes to the Claude API's Delete Invite endpoint.

**1. Set two shell variables.** Put the ID of the Invite in `INVITE_ID`. It fills the `invite_id` path parameter, a string that tells the endpoint which Invite to delete. Put your API key in `ANTHROPIC_API_KEY`.

**2. Send the request.**

```bash
curl https://api.anthropic.com/v1/organizations/invites/$INVITE_ID \
    -X DELETE \
    -H 'anthropic-version: 2026-10-21' \
    -H "Authorization: Bearer $ANTHROPIC_API_KEY"
```

The `-X DELETE` flag selects the HTTP method. The API key travels as a bearer token in the `Authorization` header. The `anthropic-version` header is optional on this endpoint, and the command above sets it to `2026-10-21`.

**3. Read the response.** A successful deletion comes back with HTTP status 200 and a body like this one:

```json
{
  "id": "invite_015gWxCN9Hfg2QhZwTK7Mdeu",
  "invite_id": "invite_015gWxCN9Hfg2QhZwTK7Mdeu",
  "type": "invite_deleted"
}
```

The `type` value `"invite_deleted"` marks the object as a deleted Invite, and `invite_id` gives that Invite's ID. If your script stores the ID, take it from `invite_id`, because `id` is deprecated.